# How to learn an unfamiliar codebase with Claude Code

Claude Code can teach as well as write code, once you configure it to explain. These steps suit a developer who has just joined a project.

1. **Switch the output style.** Open `/config` and enable the "Explanatory" or "Learning" output style. Either one has Claude explain the why behind the changes that it makes.

2. **Ask for a map.** Request an ASCII diagram of the codebase, or of a protocol that is new to you. A prompt could be: "Draw an ASCII diagram of how a request moves through this service."

3. **Request a presentation for dense code.** Claude Code can generate a visual HTML presentation that explains a piece of unfamiliar code, for example the module you have been assigned to change.

4. **Ask small questions without stopping the work.** While Claude is busy with a task, use the built-in `/btw` command:

   ```
   > /btw what does the retry logic do?
   ```

   The task continues uninterrupted, and the answer draws on the full context of the conversation. Two limits apply: a `/btw` question is single-turn, and it makes no tool calls. A question that needs Claude to run a tool belongs in a regular prompt.

5. **Test what you retained.** Build a spaced-repetition skill. A skill is a reusable workflow defined in a `SKILL.md` file under `.claude/skills/<name>/`. In this one, you explain your understanding of a topic, and Claude asks follow-up questions to fill the gaps.